Section began as a leadership training provider that was building "the business school of the future," as Anthropic's case study puts it. The company pivoted to AI upskilling in early 2023, after CEO Greg Shove started exploring generative AI. Shove said, "I quickly realized that AI was a technological shift akin to the early internet," and told the team that they would infuse AI into every aspect of the business.